Supervisors at a call center ask for a wait-time histogram. Claude reports having made one, yet the developer finds no picture in the reply's text and starts asking Claude to describe the chart in words.

The chart is delivered by reference. Files that Claude saves to its output directory while using the code execution tool appear as file IDs in the tool result, and the app downloads them through the Files API. In the Python SDK, given the Messages API `response`, check two types and collect each `file_id`:

```python
file_ids = []
for item in response.content:
    if item.type == "bash_code_execution_tool_result":
        if item.content.type == "bash_code_execution_result":
            for output_block in item.content.content:
                file_ids.append(output_block.file_id)
```

An empty list can mean the file was saved in the wrong place. Only files at the top level of the output directory, `$OUTPUT_DIR`, are captured, and anything written elsewhere stays in the container.